NYT, WSJ, and Bloomberg are the three publications given as examples of leading outlets that cite a corporate spend dataset available to Claude users. Five groups are named as the people who use it: founders, procurement leads, researchers, investors, and policy analysts. These claims come from the Claude marketplace listing for Ramp Data, the plugin that covers Ramp spend across 50,000+ businesses.